**An empty allowed list in a custom connector's view**

An MCP App view from a custom connector (added to Claude by URL) gets an empty list of embeddable origins if it opened before the user allowed them. To grant them, look first at the approval request for the tool that opens the view. When the origins aren't there, follow the line beside the view to a review. Embedded sites for custom connectors are offered to a limited set of organizations and not in every conversation. After the user allows the origins, the view's script finds each one in `app.getHostCapabilities()?.sandbox?.csp?.frameDomains`.